**Q: My Linux server has been connected to Claude Science by remote control since before mid-December 2026. Do I need to do anything before letting code edit files there?**

Yes. If you connected the machine on or before December 17, 2026, run the **Add compute** command on it once more and answer yes to the questions. You can copy the command at claude.ai/science by selecting **Add compute** under **Remote compute**.

After that, ask Claude to change or save files in a folder and choose the scope: **Read and write** file access for every chat on the machine, or one folder for one chat. Either way, code can change and delete your files with no undo, or leave a file that later runs as you, outside the sandbox.